**Q: What files does the judge produce each round in /math-proof:siege to either stop or keep going?**

In the math-proof plugin's siege skill, the judge's plan step writes one of two things into the run directory, DIR. If, and only if, the material in hand fully establishes the goal, it writes `DIR/round{r}_DONE.md`, a single line naming where the material establishes it, and writes no queries. Otherwise it writes between 1 and the round's cap of query files for the workers, numbered consecutively:

```
DIR/round{r}_q1.md
DIR/round{r}_q2.md
```

Here `{r}` is the round number. A step that raises the goal to a stronger statement composes a wave of queries for it instead, and the DONE file is never written in the same step as a raise.